A sales enablement trainer is building a slide for new hires and wants to show them what a person lookup from Claude looks like, top to bottom.

The layout comes from the contact-research skill in the Common Room plugin (anthropics/knowledge-work-plugins). The heading is `## [Contact Name] — Profile`, and nine parts follow in this order:

1. Overview
2. Details
3. Scores
4. Recent Activity
5. Website Visits
6. Spark Profile
7. Segments
8. Account Context
9. Conversation Starters

Five of the nine are conditional. Scores, Recent Activity, Website Visits, Spark Profile and Segments appear only if Common Room returned that data. Spark is the Common Room research that gives professional background, influence signals and a persona. The trainer should therefore tell new hires that a real profile can be shorter than the slide, depending on what Common Room holds for that person.